A contributor to the anthropic-sdk-python repository who feels the urge to explain a piece of code is pointed first toward renaming it, since a clearer name is preferred to a comment. Comments are the exception there. One is written only when needed, it runs no longer than a line or two, and what it records is a reason that isn't obvious. "Write no comment by default" is how the repository's `CLAUDE.md` file puts the starting position.